An IT coordinator at a property management firm is writing a how-to guide for staff who want to reach their company chat from Claude. Before he fixes screenshots and steps in a document, he asks whether the connection is finished or still changing.

The RingCentral Chat integration, which links Claude to RingCentral Team Chat, is currently in Beta. According to its listing in the Claude marketplace, the features are being actively refined and user feedback is being gathered. The listing also carries a note: "As a Beta connector, functionality and server features may evolve based on community and user feedback." What the plugin does today may therefore differ from what it does later. The coordinator marks his guide with the Beta status and repeats the listing's warning, so that colleagues know the described behavior could change.